**I'm new to this. Can someone show me a terminal command that deletes a domain from a Claude Tag Bundle?**

This curl command calls the Delete Bundle Domain method of the beta Claude API:

```bash
curl https://api.anthropic.com/v1/organizations/claude_tag/bundles/$BUNDLE_ID/domains/$DOMAIN_ID \
    -X DELETE \
    -H 'anthropic-version: 2026-10-21' \
    -H 'anthropic-beta: experimental-claude-tag-2026-10-21' \
    -H "Authorization: Bearer $ANTHROPIC_API_KEY"
```

Set three shell variables first. `BUNDLE_ID` holds the Bundle's identifier (it starts with `capp_`), `DOMAIN_ID` holds the identifier of the Bundle Domain to delete (it starts with `apr_`), and `ANTHROPIC_API_KEY` holds your API key, which is sent as a bearer token in the `Authorization` header. The `-X DELETE` flag sets the HTTP method.